A podcast app asks Claude for episode summaries as JSON with a fixed schema. Occasionally a request comes back with status 529 and `overloaded_error`, and the same request succeeds a little later. The developer wonders whether the schema has a hidden mistake.

One explanation lies in how JSON outputs work. This structured outputs feature makes Claude's response follow a schema, and the Claude API compiles that schema before Claude runs. While the API is busy compiling schemas, a request with a JSON output schema can get a 529 `overloaded_error` at that stage. Compilation can recur even for an unchanged schema.

The right response is to retry later, so he adds delayed retries for 529. Unsupported schema features show up differently, as a 400 error with details, and those call for editing the schema.